"Migrate team design systems" is the banner option that brings design systems over from standalone Claude Design at claude.ai/design. To find it, open the "Design" tab at the bottom of the Claude sidebar. Each migrated design system becomes an artifact that Claude can use in any chat, including in Claude Code. Migration may leave some cleanup to do, so each design system shows a banner with "Let Claude clean it up," which has Claude tidy its guide, tokens, and components. Design systems are in beta on Pro, Max, Team, and Enterprise plans.